# Migration plan: which of our plugins can CI publish through the Plugins API?

We want continuous integration to publish plugin updates for our Claude Enterprise organization. The Plugins API accepts a new version only for an organization-owned plugin in a `manual` marketplace, so we sorted the inventory first.

| Plugin type | Response to a version upload | Plan |
| --- | --- | --- |
| Organization-owned, `manual` marketplace | Accepted | Move to CI |
| Member-owned | `403` | Exclude from CI |
| In a marketplace synchronized from Git | `400` | Change it in its repository |

**Phase 1: packaging.** The request body takes `files[]` and `release_notes`, the same fields used to create a plugin, under the same upload requirements. Versions carry one extra rule: the manifest's `name` has to equal the existing plugin's `name`. A build for `sales-toolkit` whose manifest gives another name fails with `400`. A request body over 200 MB fails with `413`, so CI checks the archive size before sending.

**Phase 2: upload.** With the Python SDK, the archive is opened in binary mode and passed inside a list:

```python
client = anthropic.Anthropic()

with open("dist/sales-toolkit.zip", "rb") as archive:
    version = client.organization.plugins.versions.create(
        "plugin_01Hq3vX8kZcN2mB7pR4tY9wL",
        files=[archive],
        release_notes="Adds the call-prep command.",
    )
```

**Phase 3: traceability.** Each stored version keeps `release_notes` as we sent them, and claude.ai displays them in its version history, so we write them for human readers. The version's `created_by` field records the uploader. For CI that is an `api_actor` carrying the `api_key_id` of the Enterprise Admin API key in use, which lets us tell CI's uploads from other people's.